**Q: My schema requires a delivery date, and some order notes just don't mention one. If Claude fails on those, will enough retries get through?**

Possibly not. On models later than Claude 5.5, a structured outputs response that doesn't match your JSON schema can stop with `schema_enforcement_failed`. A resend can fix that, but it might not help in two situations: the input lacks a value that the schema requires, as with your dateless notes, or the input is a case that the schema can't express.

Resend once. If it fails again and your prompt and schema ask for the same keys and values, log the request or send it to a person rather than dropping it. For the date property itself, keep it required and allow `null`.